Declare first, authenticate second: that is the order for hooking an MCP server up to Claude Managed Agents in Go (beta). The declaration says which server exists and that its tools are part of the agent, and it is made once with `client.Beta.Agents.New`. Agents are persistent, so that call belongs in setup and its returned ID is stored. Credentials arrive later, when `client.Beta.Sessions.New` receives the IDs of vaults holding them for the server's URL. The agent object stays free of authentication throughout.

```go
// Step two, using the stored agent ID and a vault with the MCP credential
session, err := client.Beta.Sessions.New(ctx, anthropic.BetaSessionNewParams{
    Agent:         anthropic.BetaSessionNewParamsAgentUnion{OfString: anthropic.String(agent.ID)},
    EnvironmentID: environment.ID,
    VaultIDs:      []string{vault.ID},
})
```